When a call to the Zoom REST API fails, the status code points to the fix. An expired token shows up as a 401 on the API call, and refreshing the access token resolves it. An invalid meeting ID shows up as a 404 on GET /meetings, which calls for checking that the ID actually exists. This pairing of symptoms, causes and solutions is taken from the common-errors table in the Zoom plugin's guide "Meeting Details with Event Subscription", a partner-built file in anthropics/knowledge-work-plugins.